**Walkthrough: preparing a search-backed help bot for Claude API version `2026-10-21`**

A help bot retrieves passages from a knowledge base and sends them to the Messages API as `search_result` blocks in the `user` message. It sets `temperature` and `top_k` on every call. Here is the cleanup, in order.

**1. Leave the citations setting alone.** The bot marks its search results with `"citations": {"enabled": true}`. Version `2026-10-21` still accepts this setting on search results and on documents.

**2. Strip citation arrays from user-side text.** The retrieval step sometimes copies text blocks that carry their own `citations` array into a `search_result`. A `text` block with a non-empty `citations` array in a `user` message returns a 400 error, and being inside a `search_result` block is no exception:

```python
for text_block in text_blocks:
    text_block.pop("citations", None)
```

**3. Delete the sampling parameters.** Resetting them to their defaults is not enough, since `temperature`, `top_p` or `top_k` at any value produces a 400 error:

```python
for name in ("temperature", "top_p", "top_k"):
    request_body.pop(name, None)
```

If the bot also submits Message Batch requests, clean those the same way. A request with none of the three uses the defaults, including a `temperature` of 1.0, which matches a `2023-06-01` request that omits them.

**4. Check which model answers.** On Claude 4.7 and later models, only the defaults were accepted already, so sampling is the same as before. On a model that accepts other values, such as Claude Sonnet 4.6, a bot that lowered `temperature` for more consistent answers loses that effect after step 3. Test the integration against `2026-10-21` before releasing it.